**The order of steps for joining a Zoom Video SDK session in Vue 3**

Entering a session takes four steps, in a fixed order, in the Vue 3 example from the Zoom plugin for Claude. The join call is awaited first, the media stream is fetched only after it, the `isJoined` flag is then switched to true, and the participants list is refreshed last.

```typescript
await client.value.join(props.topic, props.signature, props.userName);
stream.value = client.value.getMediaStream();
isJoined.value = true;
updateParticipants();
```

The three arguments to `join` are component props. A Join Session button, shown while `isJoined` is false, runs these lines through the function `joinSession`.